**Worked example: dividing a web feature among agents**

Suppose a team wants several LLM agents to build a feature with a frontend and a backend. Its first plan assigns four roles: planner, implementer, tester and reviewer. Anthropic's article "Building multi-agent systems: When and how to use them" (January 23, 2026) gives grounds for revising that plan.

**The trouble with the first plan.** Dividing by type of work is called problem-centric decomposition, and Anthropic finds it often counterproductive, since it brings constant coordination overhead and loses context at every handoff. A test writer would not know the reasons behind implementation decisions, and a reviewer would lack the context of exploration and iteration. Anthropic names the effect a "telephone game." In one experiment with exactly these four roles, the subagents spent more tokens coordinating than doing actual work.

**What to merge.** Planning, implementation and testing of one feature are sequential phases of the same work and share too much context, so they belong together. The same goes for tightly coupled components that need constant back-and-forth, and for work requiring shared state that agents would have to synchronize frequently.

**What to split.** If the team has a well-defined API contract, frontend and backend are separate components with a clean interface and can proceed in parallel. Independent research paths with no shared context would also qualify.

**Where checking fits.** Blackbox verification is another effective boundary, because a verifier that only runs tests and reports results needs no implementation context. Once an agent completes a unit of work, it spawns a verification subagent before moving on, passing it the artifact, clear success criteria and verification tools. That subagent determines whether the criteria are met and does not need to know why the artifact was built that way.